Five times the context and twice the output separate the two current Claude Haiku models. The older one, Claude Haiku 4.5, has a 200K-token context window and a 64K-token max output. The newer one raises those figures to 1M and 128K, matching the current Fable, Mythos, Opus and Sonnet models. That model is Claude Haiku 5.5, which is Active and is requested on the Claude API with the alias `claude-haiku-5-5`.